Every new line of work in an event-catering planner is labelled "Assistant chef", even when it is really a request for a second opinion or a step of an automated run. The developer wants accurate labels.

Claude Managed Agents sends `session.thread_created` in three cases, and the event shows which one applies:

- A workflow run created the thread. `workflow_run_id` then holds the run's id.
- An advisor consultation started. The thread name is `anthropic.advisor`.
- A subagent thread was spawned in a multiagent session.

On any thread that a workflow run did not create, `workflow_run_id` is `null`. A `null` value alone therefore does not identify a subagent, because advisor threads have it too. The planner can test for a non-null `workflow_run_id` first and group those threads by run, then compare the name with `anthropic.advisor`, and keep "Assistant chef" for the remaining threads.